**Preview routing (Claude for Government)**

Preview routing is a tool on the Identity and access page of Claude for Government, used by tenant administrators. You enter an email address, and the tool shows how that person would be routed by the tenant's routing rules, the instructions that place people in organizations. Running a preview changes nothing. For a person who already has an account, the preview is limited: it shows which rule matches them, but it does not show whether they would be moved to another organization or refused.